**Q: Our ingestion pipeline wants structured records, and the self-hosted worker prints plain text. Is there a switch, or an environment variable I missed?**

The switch is a command-line flag. The `ant` CLI worker for self-hosted Claude Managed Agents (beta) takes `--log-format`, which sets the log output format. Its default is `text`, which explains your current output. Pass `json` for structured log ingestion:

```bash
ant beta:worker poll --log-format json
```

Here `ant beta:worker poll` is the command that claims work items from your environment's queue. If you leave the flag off, the worker keeps writing logs in the `text` format.